**I've been using `strelka` for germline work in nf-core/sarek, and a colleague says the same tool name is also a somatic option. Is she right?**

She is. In the sarek 3.7.1 reference in Anthropic's Bio-Research plugin, `strelka` appears twice among the values for `--tools`: as Strelka2 germline in the germline list and as Strelka2 somatic in the somatic list.

Three somatic callers are listed in total. They are `mutect2` (GATK Mutect2), `strelka` (Strelka2 somatic) and `manta`, which handles structural variants. The reference's example for a tumor-normal pair uses two of them plus an annotator:

```bash
--tools mutect2,strelka,snpeff
```